**`file_upload`: reliable mechanism, strict precondition**

`file_upload`, disabled by default in the Claude API's browser use tool, assigns files straight to an `<input type="file">` element, a more reliable route than driving the native file chooser. The element is given by reference:

```json
{
  "target": { "type": "ref", "ref": "ref_12" },
  "paths": ["/home/user/uploads/summary.pdf"]
}
```

Claude writes such paths while reading untrusted pages. Enable the member only if your executor resolves symlinks and `..` segments, then rejects anything outside a dedicated, allowlisted upload directory containing only the task's files.